To comment on Claude's proposed approach before it starts working in VS Code, write inline comments directly in the Markdown document that the Claude Code extension opens in the editor once planning is done. The decision itself happens in the chat panel, whose approval prompt lets you send those comments back or accept the plan. If you need to see the plan again during plan mode, the command to enter in the prompt box is `/plan`.